**Q: Claude wrote a long new file, but Replay Theater only showed me the first few lines of the diff. I assume that's deliberate and not a bug?**

Correct, it is by design. A Write tool call can replace a whole file, so the Replay Theater mod for Claude Code keeps its diffs short in two ways. It keeps only one line of context around each change, and it caps each step at 12 lines.

When a step goes past the cap, the diff shows up to 12 lines followed by "… N more lines". A skipped run of unchanged lines appears as "⋯". For Write steps, files over 400 lines are shown as all removed and then all added, with no line matching.